Budgeting asynchronous Claude work means using these input/output prices per million tokens. Claude Haiku 4.5 costs $0.50/$2.50. Sonnet 5, 5.5 and 5.6 cost $1/$5, below Sonnet 4.6 at $1.50/$7.50. Opus 5.5 and 5.6 come to $2/$10, while Opus 4.5, 4.6, 4.7, 4.8 and 5 come to $2.50/$12.50. Fable 5.2 and Mythos 5.2 are $4/$20, and Fable 5, Mythos 5, Fable 5.1 and Mythos 5.1 are $5/$25. All are Batch API rates, reflecting its 50 percent discount.